**Annotated template: what a `/vendor-review` report contains**

The Operations plugin in Anthropic's knowledge-work-plugins repository gives its `/vendor-review` skill a Markdown template for the finished report. The header records the vendor name, the date and whether the review is New, Renewal or Comparison. Seven sections follow in this order: Summary, Cost Analysis, Risk Assessment, Strengths, Concerns, Recommendation and Negotiation Points. The Summary is a recommendation of 2-3 sentences.

The cost section is a table:

```markdown
| Component | Annual Cost | Notes |
|---|---|---|
| License/subscription | $[X] | [Per seat, flat, usage-based] |
| Implementation | $[X] | [One-time] |
| Support/maintenance | $[X] | [Included or add-on] |
| **Total Year 1** | **$[X]** | |
| **Total 3-Year** | **$[X]** | |
```

Its notes column records how the license is priced, marks implementation as a one-time cost, and shows whether support is included or an add-on. The table sums costs over two horizons, the first year and three years.

The risk section is also a table:

```markdown
| Risk | Likelihood | Impact | Mitigation |
|---|---|---|---|
| [Risk] | High/Med/Low | High/Med/Low | [Mitigation] |
```

Each risk gets two separate ratings on a High, Med, Low scale, one for likelihood and one for impact, along with a mitigation.

After bulleted strengths and concerns, the report ends this way:

```markdown
### Recommendation
[Proceed / Negotiate / Pass] — [Reasoning]

### Negotiation Points
- [Leverage point 1]
- [Leverage point 2]
```

The verdict is therefore one of three choices, stated with its reasoning, and the last section lists leverage points for negotiation.